# Worked example: charting one claim with `fto-triage`

The `fto-triage` skill in the ip-legal plugin of Anthropic's claude-for-legal repository gives a first look at patents that might block a product; it is not a freedom-to-operate opinion. Suppose a user runs:

```
/ip-legal:fto-triage "an on-device speech recognition model for consumer wearables, US launch first"
```

After intake and any search, the skill has Claude narrow to the patents that most plausibly read on the product, usually the 2–5 closest technical matches, and chart each independent claim separately. A hypothetical three-part claim might come out this way:

| Claim element | Does the product practice this? | Basis |
|---|---|---|
| "A [preamble phrase]" | yes | [what in the product maps] |
| "comprising [element 1]" | yes | [mapping] |
| "wherein [element 2]" | no | [gap] |

The middle column can also read "possibly" or "depends on construction."

No row may be skipped, because of the US all-elements rule. As the skill states it, infringement requires the accused product to practice every element of at least one claim, so one element literally missing means no literal infringement of that claim.

The "no" on element 2 triggers a second, separate pass under the doctrine of equivalents. Claude notes whether an equivalents read is plausible, looking at insubstantial differences or function-way-result, and flags the question for attorney judgment. Prosecution history estoppel and claim vitiation are common bars, and the triage does not adjudicate them.

Even with that gap, the skill never concludes "no infringement." Here the fitting outcome is: "One or more elements are not clearly present; attorney review required to assess literal infringement and doctrine of equivalents." Had every element mapped as written, attorney review would be required before proceeding. Had claim construction been dispositive on an element, attorney construction would be required first.